A marketing agency's repository convention puts style files in `styles/` and scripts in `automation/`. Their developer, Hana, is packaging a Claude Code plugin and would rather not rename those folders to match the defaults, `output-styles/` and `workflows/`.

She can redirect both in the plugin manifest, `.claude-plugin/plugin.json`. `outputStyles` points to output style files or directories, and `workflows` points to workflow `.js` files or directories. Each takes one path or an array of paths, relative to the plugin root.

```json
{
  "name": "campaign-kit",
  "outputStyles": "./styles/",
  "workflows": ["./automation/", "./workflows/"]
}
```

Each key replaces its default scan. With `outputStyles` set as shown, `output-styles/` is no longer scanned. Hana still has a few files in `workflows/`, so she lists that folder explicitly beside the new one.